**I've deployed an MCP tunnel for Claude Enterprise with Docker Compose and an Owner added the connector. How do I prove it actually works?**

Run a real tool call through it with a member of your organization. The member opens their connector settings in claude.ai, finds the custom connector that points to your MCP server through the tunnel, and clicks **Connect** to sign in. Once signed in, the member asks Claude to use one of that connector's tools. That call sends a request through the tunnel to your server, and you can then look for it in the log of `mcp-proxy`, the tunnel stack's proxy. Only this tool call proves that the tunnel's domain and certificate are correct.